One managed MCP server sometimes needs different settings on Windows, macOS and Linux, such as a different executable path. Claude Desktop on 3P handles this within a single `managedMcpServers` entry through the `platformOverrides` object. Windows values go under `win32`, macOS values under `darwin` and Linux values under `linux`. Whatever an administrator writes there wins over the entry's own value on that system only, while anything not repeated is inherited from the entry. Older app versions ignore `platformOverrides` and use the entry's values, so the Windows values belong in the entry itself until all devices are updated.

```json
"platformOverrides": {
  "darwin": { "command": "/usr/local/bin/example-mcp" },
  "linux": { "command": "/opt/example/example-mcp" }
}
```